**Q: What's the "We Are / We Are Not" table in Brand Voice guidelines?**

In the guideline-generation skill of Tribe AI's Brand Voice plugin for Claude Cowork, this two-column table is the core brand identity anchor. Every row pairs an attribute of the brand with its counter. The skill illustrates the format with two example pairs:

| We Are | We Are Not |
|---|---|
| Confident | Arrogant |
| Approachable | Casual or sloppy |

Those pairs are examples of the format. For a real brand, Claude is told to derive the attributes from the most consistent patterns across the sources it was given, and each row should have supporting evidence.